**Recipe: citations from Word, Excel, CSV and Markdown content on the Claude API**

Citations let Claude return the exact passage that supports a claim. Office and data files need a little preparation first.

**Step 1: check the format.** The Messages API `document` block doesn't support .docx or .xlsx. Convert such files to plain text and include the result directly in message content. A .csv or .md file is plain text to begin with, so uploading it with an explicit `text/plain` content type is also an option.

**Step 2: build the block.** A plain text document can be supplied inline or by Files API `file_id`. Inline, the text goes in `data`:

```json
{
  "type": "document",
  "source": {
    "type": "text",
    "media_type": "text/plain",
    "data": "Plain text content..."
  },
  "title": "Document Title",
  "context": "Context about the document that will not be cited from",
  "citations": { "enabled": true }
}
```

For an uploaded file, take the `id` from the upload response and use it as `file_id`. In Python:

```python
{
    "type": "document",
    "source": {"type": "file", "file_id": file_id},
    "citations": {"enabled": True},
}
```

The same `file` source works for an uploaded PDF.

**Step 3: read the locations.** Plain text yields citations like this one:

```json
{
  "type": "char_location",
  "cited_text": "The exact text being cited",
  "document_index": 0,
  "document_title": "Document Title",
  "start_char_index": 0,
  "end_char_index": 50
}
```

The start index counts from 0, and the end index points one character past the cited span. You can display `cited_text` to users, and it adds nothing to the output token count.